**Reading a List Project Tag Keys response, field by field**

Project tags (beta) label claude.ai projects in a Claude Enterprise organization, and a tag key is the category that a tag belongs to. This Python SDK snippet lists the organization's active tag keys, newest first, using the Enterprise Admin API key in `ANTHROPIC_API_KEY`:

```python
client = anthropic.Anthropic()

for tag_key in client.beta.organization.apps.project_tag_keys.list():
    print(f"{tag_key.key}: {tag_key.id}")
```

The endpoint returns a `data` array and a `next_page` field:

```json
{
  "data": [
    {
      "type": "project_tag_key",
      "id": "tkey_011CBw5RtN2mKq8sHbYx3LdZ",
      "key": "team",
      "allow_any_value": true,
      "created_at": "2026-11-12T16:40:09Z",
      "archived_at": null
    }
  ],
  "next_page": null
}
```

One response contains at most 20 tag keys unless you ask for more. Each object has six fields: `type` (here `"project_tag_key"`), `id`, `key`, `allow_any_value`, `created_at` and `archived_at`. Three of them feed later work.

**`key`** is the name, `team` in this example. Send it when you set or remove a project's tags.

**`id`** is the identifier, `tkey_011CBw5RtN2mKq8sHbYx3LdZ` here. Send it when you add a value to the tag key's list. The two fields serve different requests, so a script that does both jobs should keep both.

**`allow_any_value`** tells you which values a project may take. With `true`, shown as **Any value** in claude.ai, any valid value works except archived values. With `false`, shown as **Predefined values only**, a project can take only a value that's on the tag key's list. The `team` key above is open, so a new team name needs no prior list entry.